`*.svc.ms` is the host pattern to allow when Claude can't read Word or PowerPoint files through the local Microsoft 365 connector in Claude Desktop on 3P, while search, mail, calendar, and Teams work. In that situation, a firewall or proxy is blocking the host that serves the PDF version of the file. If the files stay unreadable after the change, find the blocked host in the firewall's or proxy's log and allow it. Deployments that set `egressProxyPacUrl` should also consider a failing pinned proxy.